A meditation script generator toggles a flag in its database: on for each "banned" message, off for each "cleared" message. A reviewer points out that two messages swapped in transit would leave the flag wrong.

The reviewer is right for organization webhooks, a Claude API beta, where events might arrive late or out of order. A handler for the user profile events should treat each one as a cue to fetch the profile, using the event's `data.id`:

```
GET /v1/user_profiles/uprof_011CZkZCu8hGbp5mYRQgUmz9
```

The same call is `client.user_profiles.retrieve()` in Python, `client.userProfiles.retrieve()` in TypeScript, `client.UserProfiles.Get()` in Go and `ant user-profiles retrieve` in the CLI. The flag is then set from the profile's current `enforcement_status`, whatever order the events came in. A `404` means the profile was deleted. Delivery of `user_profile.enforcement_action_opened` and `user_profile.enforcement_action_resolved` isn't live, so the handler can be written but receives neither.